**Which option in `requests` or `httpx` sets a total time limit? My custom Claude Managed Agents event poller must give up on a stuck request.**

Neither Python library has a built-in total wall-clock timeout, so no such option exists. Track elapsed time with `time.monotonic()` at the loop level, and break or cancel when a single request runs past your time budget. A watchdog thread can do the cancelling, or `asyncio.wait_for()` around async httpx:

```python
import asyncio
import time

async def poll_once(http, url, budget_seconds):
    # http: configured httpx.AsyncClient; url: .../v1/sessions/{id}/events
    started = time.monotonic()
    try:
        return await asyncio.wait_for(http.get(url), timeout=budget_seconds)
    except asyncio.TimeoutError:
        print(f"cancelled after {time.monotonic() - started:.1f}s")
        return None
```

If you can use the SDK, prefer `client.beta.sessions.events.list()`, which handles timeout and retry.